The cloud browser is one of the browsers where Claude can use saved logins, the website usernames and passwords you store so Claude can sign in for you. It runs on Anthropic's servers, and your password is entered there whether the login is set to "Ask every time" or "Always allow." Anthropic doesn't use saved passwords to train its models. Saved logins are in beta, rolling out gradually on Pro, Max, and Ultra plans in the US.